The **Subdomain** field in the Claude Console's Create session dialog box takes the subdomain that your proxy's `routes` map sends to an MCP server, such as `wiki`. The **Path** field takes the path that the server expects, such as `mcp`. They combine with the MCP tunnel's assigned **Domain**, of the form `abcd1234.tunnel.anthropic.com`, to form the server's URL. Check the outcome on the **Resolves to** line, which here should read `https://wiki.abcd1234.tunnel.anthropic.com/mcp`. This setup is for Claude Managed Agents sessions; MCP tunnels on Claude Platform are in research preview.